**Some of our Amazon Bedrock requests began returning 400 after a colleague enabled Enterprise Frontier Safeguards account-wide. We're an EFS platform. Could those be connected?**

They could be. With Enterprise Frontier Safeguards (EFS) on for an entire AWS account or AWS Organization, requests that don't name a linked project can fail with a 400 error. A linked project is an end customer's Bedrock project tied to their user profile. Errors aren't the only cost, because the blanket setting also defeats the isolation between end customers. A platform attests to each customer's eligibility one at a time, and each customer must sit in a separate project. EFS belongs only on the projects of eligible end customers, with the account-level setting off.